**Q: How long can a contact go quiet before the Common Room plugin's guide says I should do something?**

The Contact Signals Interpretation Guide in the Common Room plugin's contact-research skill sets two thresholds among its relationship signals. No activity in 30+ days means the relationship is cooling, and a gentle check-in is appropriate. No activity in 90+ days means the contact is dormant and may need re-engagement from a different angle. The suggested response changes between the two marks: a light touch fits the first, while the longer silence may call for a new approach. A contact silent for five weeks is cooling under this reading, and one silent for four months is dormant.